`vault_credential.refresh_failed` is the webhook that Claude Managed Agents (beta) provides for MCP OAuth credentials that cannot refresh. Scheduled runs have their own pair: `deployment_run.failed` and `deployment.paused` are where you see runs that fail to start a session. Subscribe to the ones that match the features you use, and verify the signature on each delivery you receive.